The office manager of a notary's practice is asked to set up a legal research add-on for the team's assistant. She has three practical questions: can it alter anything in their account, will it paste whole statutes into the chat, and what do they need in order to use it?

The Claude marketplace listing for Aptus.AI - NextOS answers all three. The plugin is read-only, meaning it makes no changes to the user's account. It never returns the full text of a source; its reports carry short verbatim quotations and a link to the full text on the Aptus.AI platform, so staff who want a complete document follow that link. Using it requires an Aptus.AI account with an active subscription, which she should confirm the practice holds.